Automatic caching fits a chat history that keeps growing. In this mode of Claude prompt caching, a top-level `cache_control` field in the Messages API request tells the system to set the cache breakpoint, the end of the cached prefix, on the last cacheable block. The placement happens for every request, so the breakpoint follows the conversation forward. Adding a turn requires no edit to any `cache_control` marker. The mode is available on every platform other than Amazon Bedrock (`bedrock-runtime`).